Long-time customers of a concert ticket site try the new Claude login button and end up in an empty second account, without their order history. The back end creates an account whenever it sees an unfamiliar identifier.

With Sign in with Claude, a Beta Service, that identifier is the ID token's `sub` claim, and a new `sub` calls for one more lookup first: does an account already have the same email address? The check needs the `email` scope, so the site requests `openid email`. If no account has the address, it presents its privacy policy and its own terms, then creates the account. If one does, the `email_verified` claim decides: `true` means use it, and absent means the customer logs in to it once first. The site then stores the `sub` on the new or existing account and starts its own session.